A developer reviewing the TRES Finance plugin for Claude Code asks where Claude gets the list of networks it accepts when onboarding wallets. She expected to find a fixed list of valid names somewhere in the skill file.

The tres-wallets-upload skill takes the list from the live schema. Step OC-3 tells Claude to always fetch the values of `ParentPlatform`, the enum of valid platform names in Tres Finance, from the TRES MCP schema and never to hardcode them. The call goes through the TRES MCP introspect tool:

```graphql
# Via TRES MCP introspect tool:
introspect("ParentPlatform")
```

It returns the full list of valid enum values, which Claude uses in two places: the network dropdown and validation. The skill counts this schema fetch among its mandatory API steps, so Claude is told to run it even when the result seems obvious.